A product manager at a recipe app is writing a short internal note for her developers. An Owner is about to switch their Workspace away from the organization's zero data retention, and the team has asked what actually happens to the prompts they send and the responses they get back.

For a Claude API organization that uses zero data retention, turning on "Standard data retention (30-day retention)" for a Workspace in the Claude Console has two effects on data. Inputs, Outputs, and other data from that Workspace are retained for 30 days by default, and Anthropic may access them for safety and security purposes. Her note can add that this holds only for requests sent after retention is turned on, and that the organization's other Workspaces aren't affected by the change.